**Many small scripts can add up**

Several modest scripts in one thread can run into trouble together even though none is large, because what they use is summed: the scripts themselves, the data that they hold, and the calls that they have open. Heavy memory use elsewhere, in other threads or sessions, can shrink the amount available. That combined, variable ceiling is the memory limit that the server applies to a thread's open scripts under async tools, a Claude Managed Agents beta feature.